`ANTHROPIC_GOOGLE_CLOUD_PROJECT` takes your Google Cloud project ID, and its companion `ANTHROPIC_GOOGLE_CLOUD_WORKSPACE_ID` takes the workspace ID that begins with `wrkspc_`.

```bash
export ANTHROPIC_GOOGLE_CLOUD_PROJECT="my-project-id"
export ANTHROPIC_GOOGLE_CLOUD_WORKSPACE_ID="wrkspc_01AbCdEf23GhIj"
```

Once they're set, the beta SDK client for Claude Models on Google Cloud (Anthropic managed) and the `ant` CLI both pick up the project and workspace. Use the latest `ant` CLI: a version without support for this offering ignores the variables, then sends the request to the Claude API with another configured credential or fails with an authentication error.